**Authenticating a Python MCP client with an ID and secret**

A Python worker that holds a client ID and secret can call an MCP (Model Context Protocol) server with no user present. It names the server URL, requests scopes such as `"read write"`, pins the trusted authorization server, and supplies its own token storage. Because client secrets are long-lived, rotate them regularly and scope them to the minimum permissions. The class that takes these settings lives in `mcp.client.auth.extensions.client_credentials` and is named `ClientCredentialsOAuthProvider`.

```python
from mcp.client.auth.extensions.client_credentials import (
    ClientCredentialsOAuthProvider,
)


class InMemoryTokenStorage:
    def __init__(self):
        self.tokens = None
        self.client_info = None

    async def get_tokens(self):
        return self.tokens

    async def set_tokens(self, tokens):
        self.tokens = tokens

    async def get_client_info(self):
        return self.client_info

    async def set_client_info(self, client_info):
        self.client_info = client_info


provider = ClientCredentialsOAuthProvider(
    server_url="https://mcp.example.com/mcp",
    storage=InMemoryTokenStorage(),
    client_id="my-service",
    client_secret="s3cr3t",  # sample value
    scope="read write",
    issuer="https://auth.example.com",
)
```